Marcus carves wooden ornaments and sells them on Etsy. His trouble is timing: he is never sure which occasion deserves his attention this month, or how early to get going.

The `seasonal-calendar` skill in Seasonal Planner for Etsy, a plugin in the Claude marketplace, is built for that question. It shows which holidays and seasons an Etsy seller should prepare for now and which come next. It gives three kinds of dates: when to start, the holiday itself, and the clean-up week. The skill is meant for cases where a seller asks what season to prepare for or when to list, so with the plugin added Marcus can ask Claude, "What season should I be preparing for?"